**Q: We plan on one vault per customer in Claude Managed Agents. I assumed the display name was the only label available, so I was going to cram our internal user ID in there. Is there anything cleaner in the Java SDK?**

There is. A vault, the beta Managed Agents object that holds MCP server credentials, accepts metadata at creation, and an ID pointing back to your own user record fits there. Build a `VaultCreateParams.Metadata`, add each key with `putAdditionalProperty`, and wrap the value with `JsonValue.from(...)` from `com.anthropic.core.JsonValue`.

```java
import com.anthropic.core.JsonValue;
import com.anthropic.models.beta.vaults.VaultCreateParams;

var vault = client.beta().vaults().create(VaultCreateParams.builder()
    .displayName("Alice")
    .metadata(VaultCreateParams.Metadata.builder()
        .putAdditionalProperty("external_user_id", JsonValue.from("usr_abc123"))
        .build())
    .build());
```

With this arrangement the display name stays readable, while `external_user_id` records which of your users the vault belongs to.